`default_config: {enabled: false}` on a Claude Managed Agents `mcp_toolset` turns an MCP (Model Context Protocol) server's tools off by default, and `configs: [{name, enabled: true}]` turns chosen ones back on, which makes an allowlist. Each `configs` entry takes only `name`, `enabled` and `permission_policy`. The `name` is the bare tool name as the server reports it. A `type` field is not accepted, and neither are the web settings that `web_search` and `web_fetch` take in the agent toolset.